The nf-core/sarek samplesheet is a CSV file listing the input data, and its columns depend on the starting file type. For FASTQ input the columns are `patient,sample,lane,fastq_1,fastq_2`, and each lane of a sample gets its own row:

```csv
patient,sample,lane,fastq_1,fastq_2
patient1,tumor,L001,/path/to/tumor_L001_R1.fq.gz,/path/to/tumor_L001_R2.fq.gz
patient1,tumor,L002,/path/to/tumor_L002_R1.fq.gz,/path/to/tumor_L002_R2.fq.gz
patient1,normal,L001,/path/to/normal_R1.fq.gz,/path/to/normal_R2.fq.gz
```

For BAM/CRAM input the columns are `patient,sample,bam,bai`. Both layouts appear in the sarek 3.7.1 reference of Anthropic's Bio-Research plugin.